A construction estimating app sends Claude large bid packages through the first-party Claude API. Its developer once wrote a splitter that chops any request over 32 MB into pieces, and then stitches the answers together. A typical package comes to about 70 MB, so it goes out in three parts.

That byte threshold is out of date. On October 28, 2026, the maximum request size on the first-party Claude API rose from 32 MB to 128 MB. The change covers two APIs: the Messages API and the Token Counting API. A 70 MB request is now under the size limit for both sending and counting tokens.

The developer can move the splitter's threshold to 128 MB. The increase is stated for the first-party Claude API, so the new threshold belongs on requests sent there.